Backups for the Claude API's text editor tool (`str_replace_based_edit_tool`) are something your application builds itself. The system should copy each file before Claude is allowed to edit it, and this matters most for important or production code. Where the copies live also counts: choose a backup directory that sits outside every directory Claude can edit with the tool.